**Empty `plugin_errors`: scope of the result**

An empty `plugin_errors` list from marketplace validation in the Claude Enterprise Plugins API reflects only the checks that a synchronization starts with. Validation runs no content scan, so a plugin can still fail or be skipped later. Files the scan cannot check are one example. With content scanning on, an update to an existing plugin is skipped if the synchronization finds the problem, and the served version does not change. A plugin new to the marketplace is stored, but its scan ends `errored` and members do not receive it.